**What to put in Cowork global instructions**

Global instructions in Claude Cowork, the brief Claude references in every session, should cover three subjects. The first is who the user is and what they do. The second is the shorthand and acronyms the user relies on, so that Claude doesn't have to ask what a phrase like "the QBR deck" means. The third is how the user likes output delivered, which includes things such as format, length and tone.